A developer at a bike rental company wants an agent to clean up monthly trip data. His workaround is pasting chunks of a CSV into messages, which is tedious to maintain.

Claude Managed Agents, in beta with the `managed-agents-2026-04-01` header, supports adding files. He uploads the CSV and mounts it in the session's sandbox, the environment where the agent works, so the agent can read and process it there.

Results travel the other way. The agent writes output files to `/mnt/session/outputs/`, and he lists them through the Files API using the session ID as `scope_id`. In the Python SDK:

```python
files = client.beta.files.list(scope_id=session.id, betas=["managed-agents-2026-04-01"])
if files.data:
    content = client.files.download(files.data[0].id)
    content.write_to_file("/tmp/output.txt")
```

A file can show up a few seconds after the session goes idle, so he lists again after a short delay if it is missing.